Candidate rollup rules proposed by `tres-rollup-rules` in the TRES Finance plugin for Claude Code are vetted before anything is created. No arguments carry the candidates to the vetting step: it is invoked through the Skill tool, and its instructions arrive in the context where the rule objects already sit. Claude is told to work through the candidates singly, write one verdict line per candidate, and hand control back to Step 2.5 of `tres-rollup-rules`. This quality gate is Mode A of the `tres-rollup-review` skill.